How many words of oral-history interviews fit into one request? A genealogy app's upload screen answers with a rule copied from an older project: 1M tokens holds about 750,000 words. A family then uploads 620,000 words, and the screen approves them for Claude Haiku 5.5.

That rule describes models from before the current Claude tokenizer, which was introduced with Claude Opus 4.7. A tokenizer determines how text divides into tokens, and the current one, which Claude Haiku 5.5 uses, fits less text into the same count.

| Tokenizer | 1M tokens holds roughly |
| :-- | :-- |
| Current (introduced with Claude Opus 4.7) | 555k words, or 2.5M Unicode characters |
| Models before it | 750k words |

At 620,000 words, the collection is likely too large for Claude Haiku 5.5's 1M token context window. The upload check should use about 555k words or 2.5M characters as its rough ceiling.